**Q: My OAuth server already accepts `127.0.0.1` redirects on any port. Is that enough for Claude Code to sign in to my remote MCP server?**

A: Not quite. Claude Code uses a loopback redirect, meaning the callback points back at the user's own machine, and it needs a port-agnostic match for `localhost` in addition to `127.0.0.1`. Port-agnostic means your authorization server accepts the redirect whatever port number it carries. Extend the rule you wrote for `127.0.0.1` so it also covers `localhost`. Claude's OAuth client is more specific here than the MCP authorization specification, so a server written only against the specification may be missing the `localhost` case.